**Q: Full list of fields in MCP tool annotations? Which are required?**

None are required. The `ToolAnnotations` interface in the Model Context Protocol (MCP) specification, version 2026-07-28, has five properties, and each one is optional: one string and four booleans.

```typescript
interface ToolAnnotations {
  title?: string;
  readOnlyHint?: boolean;
  destructiveHint?: boolean;
  idempotentHint?: boolean;
  openWorldHint?: boolean;
}
```

`title` is a human-readable title. `readOnlyHint` covers whether the tool leaves its environment unmodified, `destructiveHint` whether its updates may be destructive, `idempotentHint` whether repeated calls with the same arguments have no additional effect, and `openWorldHint` whether it may interact with external entities. `destructiveHint` and `idempotentHint` are meaningful only when `readOnlyHint == false`. All five properties are hints that may not describe the tool faithfully.